**To keep advisor spend down, which setting do I want: the uses one or the tokens one? Aren't they two ways of doing the same thing?**

They control different quantities. On the Messages API advisor tool (beta), `max_uses` caps how many times the executor model can consult the advisor model in a turn, and it is unlimited by default. `max_tokens` caps the advisor's output on each call. It must be at least 1024 and defaults to the advisor model's output cap. Both are integers and can be combined:

```json
{
  "type": "advisor_20260301",
  "name": "advisor",
  "model": "claude-opus-5-6",
  "max_uses": 4,
  "max_tokens": 2048
}
```

One exception: if a turn is resumed with a resumption token (Resumable Messages, beta), `max_uses` applies per request instead. Managed Agents offers neither option.